**Is there a way to make and manage a small business website without leaving Claude?**

Yes, there is a plugin built for that. Business Websites by Sitelas is listed in the Claude marketplace, and its listing says it lets you build and run your business website from Claude. "Run" is the part worth noticing: the plugin is presented as covering ongoing work on the site as well as the initial build. The listing mentions updating prices and services by chat and drafting replies to new enquiries in Claude, and it is pitched at local businesses such as plumbers, electricians, auto shops and gyms. These descriptions come from the plugin's own marketplace listing.